**Progress messages and warnings in an Agent Skill script: stdout or stderr?**

Send them to stderr. A script bundled in an Agent Skill should keep data and diagnostics apart: structured data (JSON, CSV or TSV) goes to stdout, while progress messages, warnings and other diagnostics go to stderr.

An agent reads both streams when it runs the script. With the two separated, it can capture clean, parseable output from stdout and still has the diagnostic information available when it needs it. A verbosity option should follow the same split, and the script's `--help` text can say so:

```
  --verbose          Print progress to stderr
```